**Q: Does the Brand Voice plugin come with any worked examples of rewritten copy?**

Yes. Brand Voice is a Tribe AI plugin for Claude Cowork, kept in the `partner-built` folder of the GitHub repository anthropics/knowledge-work-plugins. Its brand-voice-enforcement skill includes a reference file of worked examples at this path:

```
partner-built/brand-voice/skills/brand-voice-enforcement/references/before-after-examples.md
```

Each content type in the file gets three parts. First comes a generic version of the text, headed "Before (Generic)". Next is the same piece rewritten in the brand's voice, headed "After (Brand Voice Enforced)". Last is a "What Changed" list of annotations that explain what was altered and why. Together they show how brand voice enforcement turns generic content into on-brand output.